**I pasted my usual git clone URL into a Claude Managed Agents `github_repository` resource and got `invalid_request_error`. Surely any URL git understands is fine?**

It isn't. Claude Managed Agents (beta) accepts one shape for the `url` field: the repository's HTTPS address written as `https://github.com/<owner>/<repo>`, with no `.git` on the end. Anything else, SSH URLs included, is rejected with `invalid_request_error`. If your URL ends in `.git`, remove the suffix; if it is an SSH address, rewrite it as HTTPS. A valid entry in Python:

```python
{
    "type": "github_repository",
    "url": "https://github.com/org/repo",
}
```

The field is required, and it is named `Url` in C# and `URL` in Go.